**Q: Claude always asks before it deletes anything, correct?**

Not always. By default, Claude asks before permanently deleting files in folders you've connected, meaning folders on your computer that you gave it access to in Claude Desktop so it can read, organize, and create files there.

That protection has two gaps. It doesn't cover computer use, the feature in which Claude operates apps on your computer by clicking, typing, and navigating your screen. It also doesn't cover the files that a task keeps for itself, whether they sit in the cloud or on your computer. This applies in the unified Claude experience, where chat and Claude Cowork share one conversation.